MuuMuu Domain, GMO Pepabo's plugin in the Claude marketplace, covers the early steps of buying a domain through conversation with an AI. A user can search for available domains, compare pricing and start a purchase. The payment step is not handled in the conversation: the user completes it personally on the site of Muumuu Domain, the registration service that GMO Pepabo operates.